When a native SDK raises a callback on a background thread and the event has to reach managed code, the Zoom plugin's Windows Video SDK guide has the callback do three things: assign the stored GC-safe reference to a local `ManagedWrapper^` handle, confirm the handle is non-null, and call a method on it. The stored reference is a `gcroot<ManagedWrapper^>` member filled in by the constructor, with the managed `ref class` only forward-declared. The native class holding it, which implements the SDK's callback interface, is named `NativeEventHandler` in the guide's C++/CLI sample.

```cpp
void onDataReceived(const unsigned char* data, int length) override {
    MyLibraryWrapper::ManagedWrapper^ wrapper = m_managed;
    if (wrapper) {
        array<Byte>^ managedData = gcnew array<Byte>(length);
        Marshal::Copy(IntPtr((void*)data), managedData, 0, length);
        wrapper->FireDataEvent(managedData);
    }
}
```